**I allowed the Git host. Why does the GitHub example need more?**

*Following the hosted Accessing GitHub guide on our self-hosted Claude Managed Agents server. The Git host is already allowed in the server's settings. Am I done, or is there a second step for that guide's sample agent?*

There's a second step for that particular agent. Allowing the Git host in your server's settings is what any work in a Git repository requires on a self-hosted server, and you've covered it. The example agent in the hosted GitHub guide also needs this host on the allowlist for MCP servers:

```text
api.githubcopilot.com
```

So running the example takes two changes: the Git host allowed in the server's settings, and `api.githubcopilot.com` added to the MCP server allowlist.